Google Cloud (Anthropic managed) accepts Message Batch creation requests for Claude at a URL on `claude.googleapis.com`. A Message Batch is a group of Messages API requests processed together. The Google Cloud project and the workspace ID are both segments of the URL path, with `locations/global` between them and `invoke/v1/messages/batches` at the end:

```
https://claude.googleapis.com/v1/projects/$ANTHROPIC_GOOGLE_CLOUD_PROJECT/locations/global/workspaces/$ANTHROPIC_GOOGLE_CLOUD_WORKSPACE_ID/invoke/v1/messages/batches
```